**Q: hierarchy for Claude Tag settings? top to bottom pls**

Three levels, from broadest to narrowest:

1. Your organization's Slack defaults, which are kept in claude.ai.
2. Each Slack workspace, which inherits from those defaults.
3. Each Slack channel, which inherits from its workspace.

Knowing the order doesn't tell you the result, though. Every setting of Claude Tag (Claude working as a teammate in Slack) follows an inheritance rule of its own, so what holds for one setting may not hold for the next. Instructions are an example: a channel's are added to its workspace's. Check the rule for the particular setting before changing it through the Claude Tag API, a beta available only to Claude Enterprise organizations.